The `read:academy` scope is what an Enterprise Admin API key needs in order to read Claude Academy enrollments, the records of members in Anthropic's courses on using Claude. The Claude Enterprise organization's primary owner creates a key with this scope in claude.ai. Two limits apply. The scope can't be added to a key that already exists, and a key reads only the organization in which it was created.